An administrator who needs the users of an organization from Python gets them as `SyncPage[OrganizationUser]` from GET /v1/organizations/users. One user is read with GET, or changed with POST, at /v1/organizations/users/{user_id}, and either request gives back an `OrganizationUser`. In the Anthropic Python SDK these three operations are `list(**params)`, `retrieve(user_id)` and `update(user_id, **params)`, all on `client.organization.users`.

```python
# client is the SDK client; params holds keyword parameters
users = client.organization.users
all_users = users.list()                  # SyncPage[OrganizationUser]
changed = users.update(user_id, **params) # OrganizationUser
```